**Our price list changes every month. What's the right way to refresh the copy stored in Claude's Files API while keeping the same entry?**

An existing entry can't be refreshed. Files in the Files API are immutable after upload: you cannot modify the content or rename the file, and the expiration is set once at upload and cannot be changed afterward.

The monthly routine is to upload the new price list as a new file, point your Messages requests at the `file_id` that the upload returns, and delete the old file. In Python, the last step is:

```python
client.files.delete(file_id)
```

Pass the old file's ID there, and do so carefully, because deleted files cannot be recovered.